**Support reply: "Our customer wants maximum accuracy. Where do reviewers go?"**

Thanks for the details. You have two agents on Claude Managed Agents (beta): one audits a batch of 80 grant applications, and the other answers staff questions about grant policy one at a time. The answer differs for each.

*The batch auditor.* This agent uses a dynamic workflow run, meaning a workflow that the agent writes and executes across many agents. Your current prompt has the run read applications in parallel and combine the findings. That design delivers speed and coverage. To raise quality, ask for a second look:

```text
In a run, use one agent per application. Then have a second agent review every application, not only the flagged ones, and look for what the first one missed. Anything that fails review is redone and reviewed again.
```

Audits, reviews, research and jobs that stress accuracy or completeness are the cases this line is for. Expect about one more agent per item, so roughly 160 agents in place of 80, before anything is redone. Tell your customer about that cost, and remove the line if they later want the job cheap or fast.

*The policy assistant.* Add no reviewer here. The second look applies to the items of a run, and an agent that handles single questions still works out each answer itself, with no checker agents and no second model pass, however strongly accuracy is stressed. Give it the documents and tools it needs, tell it in its `system` prompt to check its own work before replying, and raise its effort above the model's default. If the customer explicitly asks for a checker, you can build one.